**Q: Fast mode and the effort setting both make Claude quicker, so they're basically the same thing, right?**

No. They pay for speed in different ways.

Fast mode delivers up to 2.5x higher output speed, and you pay for it in money: it carries premium pricing. It works only on supported Claude models, and 2.5x is an upper bound.

The effort parameter, supported by several Claude models, trades intelligence for both speed and cost. With effort, what you give up for a faster and cheaper response is intelligence.

If output speed matters and your budget allows a premium, look at fast mode on a supported model. If you need to cut cost as well as time, start at your model's recommended effort level and adjust it based on your evals.